Asked how his company feels about software suppliers learning from its data, a general counsel at a publishing house wants to say "depends on the deal" and move on.

The commercial-legal plugin in Anthropic's claude-for-legal repository doesn't treat that as a complete answer. Its cold-start-interview skill, the setup interview that writes the team's practice profile, says a single "Hard no / case-by-case / don't care" on AI/ML training rights is not enough. The reason lies downstream: the plugin's review skill runs a seven-point sub-checklist on this clause, and each dimension needs its own playbook position, meaning the team's stated stance on that point.

So the skill has Claude ask through each dimension separately: explicit training grants, implicit grants via privacy-policy incorporation, anonymization standard, competitive contamination, opt-out scope and durability, output ownership, and downstream regulatory chain.